Grace develops a project-tracking bot and wants to read the project number as soon as Claude starts writing it. She looks at each incoming fragment and finds text cut off mid-word, with no fragment forming a whole JSON object.

This is how the Messages API streams a tool call's input. It arrives in `content_block_delta` events whose `delta` has the type `input_json_delta` and a `partial_json` string. The pieces can break anywhere, even inside a key or a value:

```text
{"type": "content_block_delta", "index": 0,
 "delta": {"type": "input_json_delta", "partial_json": "{\"project_"}}
{"type": "content_block_delta", "index": 0,
 "delta": {"type": "input_json_delta", "partial_json": "id\": \"MEG-2"}}
{"type": "content_block_delta", "index": 0,
 "delta": {"type": "input_json_delta", "partial_json": "026-0142\"}"}}
```

Here both the key `project_id` and the value `MEG-2026-0142` are split across events. In Python, Grace can call `stream.get_final_message()` after the stream ends to get the finished response.